Running bash commands, reading, writing and editing, matching with glob and grep, fetching web content and searching the web are all things a Claude Managed Agents agent can do with built-in tools. A developer does not have to define these as custom tools. The bash, read, write, edit, glob, grep, web fetch and web search tools together form the agent toolset, and the agent works with them in its sandbox.